Justin Spahr-Summers and David Soria Parra were the two people placed at the top of the Model Context Protocol (MCP) project's hierarchy when its governance was formalized. Their role, which carried the power to appoint and remove Core Maintainers and admin access to all infrastructure, was Lead Maintainer. The pair were named in SEP-932, the Specification Enhancement Proposal created on 2025-07-08, a document kept as a historical record in which subsequent changes are not shown.